**Applying a Claude Tag entry to all paths on a host**

Covering an entire site with an allow or block entry in a Claude Tag Bundle takes no path setting at all. A new entry that says nothing about paths matches every path, and so does one that sends `null` for `path_patterns` (`PathPatterns` in C# and Go, `pathPatterns` in Java and PHP). What you can't skip is naming the site, because both kinds of entry require `hosts` in `match`. The Claude Tag API is a beta for Claude Enterprise organizations only.

```json
{"match": {"hosts": ["wiki.example.com"], "path_patterns": null}, "action": {"type": "allow"}}
```